**"Rebuild without a backup": the five steps in sequence**

"Rebuild without a backup" recreates the lost Docker Compose `data/` of a Claude Enterprise MCP tunnel when no current backup exists.

1. Make the directory: `sudo install -d -m 0700 -o 65532 -g 65532 data`.
2. Store the connect token again, leaving the stack unstarted.
3. Put the certificates back.
4. Create both containers again, unless switching to a certificate authority (CA) that setup added has done that already.
5. If the connect token is new, have an Owner revoke the old one.